**Q: Someone told me Claude Code's local transcripts now hold enough detail to replay an API request exactly. Is that accurate?**

A: It is, starting with Claude Code 2.1.300. Local session transcripts were changed to also record three things for each API request: the system prompt, the tools and the parameters. The stated purpose is that a transcript you choose to share can reproduce a request exactly. The recording goes into the local transcript, and sharing it is your choice. A transcript you do hand to someone from 2.1.300 onward carries each request's system prompt, tools and parameters along with it.